**Q: I get pulled into meetings constantly. I believe I can stop the product-legal setup halfway and keep my answers. True?**

A: True. Say "pause," "stop" or "let me come back to this." The cold-start-interview skill in the product-legal plugin (Anthropic's claude-for-legal repository) then has Claude write a partial configuration to `~/.claude/plugins/config/claude-for-legal/product-legal/CLAUDE.md` with this comment at the top:

```
<!-- SETUP PAUSED AT: [section name] — run /product-legal:cold-start-interview to resume -->
```

Unanswered fields get `[PENDING]` markers, which are distinct from `[PLACEHOLDER]` markers. When you run `/product-legal:cold-start-interview` again and the paused configuration is found, Claude is to offer to pick up where you left off or start over, and not to re-ask questions you already answered.